The alts-brief skill in Anthropic's Claude for Financial Advisors plugin lets two sources' figures share a row only when they are the same fund. The test is that the names match once case, spacing and punctuation are set aside, with the same fund number or series, and the same share class or none stated by either. A pair that passes is one fund by rule, and the advisor is not asked to confirm it. Names that differ by more than a near-match are different funds, again with nothing asked. The skill settles this before merging because a wrong merge puts one fund's figures under another's name.